Raising a pass rate from 62% to 93% while paying roughly a quarter of the token cost per attempt (about $0.010 USD in place of $0.041 USD) left each passed attempt about 84% cheaper. These numbers rest on one run per model on Anthropic's Claude Managed Agents task set. The older model was Claude Haiku 4.5, run as served, and its replacement was Claude Haiku 5.5 with effort set to `medium`.